At a furniture retailer, an engineer named Diego keeps product specifications in one searchable collection and assembly instructions in another. Shoppers type questions into a single box, and he needs a way to send each question to the right collection.

LlamaIndex, a data framework for LLM-based applications that benefit from context augmentation, has a component for this called `RouterQueryEngine`. It routes user queries to different indices, which is the term for searchable collections of data like Diego's two. Anthropic's Claude Cookbooks repository, anthropics/claude-cookbooks, shows how to use it in the notebook `Router_Query_Engine.ipynb`, found in the `third_party/LlamaIndex` folder. That folder holds cookbooks for building LLM applications using Anthropic and LlamaIndex. Diego's problem is one input box with several indices behind it, so `Router_Query_Engine.ipynb` is the notebook that matches it.